Removing an external key config straight through the Claude API takes two shell variables in curl: `$EXTERNAL_KEY_ID` for the key to delete and `$ANTHROPIC_API_KEY` for bearer authentication. No workspace may still reference the config, or the request fails. The command below invokes the beta organization endpoint named Delete External Key.

```bash
curl https://api.anthropic.com/v1/organizations/external_keys/$EXTERNAL_KEY_ID -X DELETE -H 'anthropic-version: 2026-10-21' -H "Authorization: Bearer $ANTHROPIC_API_KEY"
```